**Is letting Claude control a browser really any riskier than an ordinary chat integration?**

Anthropic's README for the `browser-use-demo` quickstart, in the `claude-quickstarts` repository, says browser automation poses unique risks that are distinct from standard API features or chat interfaces, and that these risks are heightened when the tool interacts with the internet. It suggests considering several precautions. Run the browser in an isolated virtual machine or container with minimal privileges, to prevent direct system attacks or accidents. Avoid giving the model access to sensitive data such as account login information, to prevent information theft. Consider an allowlist of domains, meaning a list of the sites that are permitted, to reduce exposure to malicious content.